Hosts, methods, path patterns, ports and a condition are grouped together in the example Claude Tag Bundle Domain (a Bundle's network rule) returned by the Claude API's beta Get Bundle Domain endpoint. The fields `hosts`, `methods`, `path_patterns`, `ports` and `condition` all sit inside the object named `match`. The value `"allow"` appears separately, as `{"type": "allow"}`, and the object that holds it is named `action`.